Some work in a Slack channel recurs on a timetable, and some needs doing whenever a certain thing happens in the channel. Claude covers both when it is a workspace member: scheduled routines handle the first kind, and a standing responsibility, which Claude acts on when an event occurs in the channel, handles the second. Both capabilities come with Claude Tag and go beyond replying to a single tag.